**Ordering the work by cost when hunting preserved-thinking breaks**

Claude models with preserved thinking, Claude Fable 5.1 and Claude Haiku 5.5 among them, bind each `thinking` block to the system prompt, tools and earlier messages. A harness that edits any of these between requests causes a prefix break: the later reasoning is dropped or the request fails. Finding such edits mixes billed work with desk work, and the order matters.

**A small fixed purchase comes first.** This Python command proves the check is wired:

```text
python3 shared/preserved-thinking-migration/drop_block_probe.py --self-test --model <the target model id> --yes
```

It costs three short requests at the model's normal rates: one mint and two replays. As with any run that exercises the model, quote the cost and obtain approval beforehand.

**Desk work comes next.** Diff consecutive request bodies and read the harness code. These steps point to the suspicious paths before money goes into replays.

**Replays supply the strongest evidence.** The ranking by strength differs from the working order: the API's own diagnosis is first, the request diff second, and the code third. The lower-ranked sources remain necessary, because the API names only the shape of an edit, and the diff and the code turn that into a line number.

**The replay tool depends on the platform.** `drop_block_probe.py` cannot replay captures taken on Amazon Bedrock or Google Cloud Vertex AI. A team on either platform should plan to run the account's own client and read `input_transformations` from its responses to see which blocks were dropped.